**Our older code calls the deprecated deal endpoints in Zoom Revenue Accelerator. I assume moving to the current ones means requesting different scopes?**

No, the scopes stay the same. The Zoom plugin's granular-scopes reference, in Anthropic's knowledge-work-plugins repository, gives the deprecated and current versions of the four deal endpoints identical OAuth scopes:

- List deals: `zra:read:list_deals`
- Get deal information: `zra:read:deal`
- Get deal activities: `zra:read:list_deal_activities`
- Delete activity from the deal: `zra:delete:deal_activity`

All four also appear in an `:admin` form, for example `zra:read:deal:admin` and `zra:delete:deal_activity:admin`. The `zra:` prefix stands for Zoom Revenue Accelerator. An app that holds these scopes for the deprecated deal endpoints already holds the ones listed for the non-deprecated versions.